**Flashcards: tool runner identifiers in the Go and Java SDKs**

These cards cover the beta tool runner, the SDK helper that runs tools when Claude calls them and manages the conversation. The examples use Claude Opus 5.6 and a document search tool. Cover each answer and recall it.

**Go, card 1.** *Which call defines the tool, and what must follow it?*
`toolrunner.NewBetaToolFromJSONSchema("search_documents", "Search documents for relevant information.", handler)`. It returns the tool and an error, and you check the error.

**Go, card 2.** *What arguments reach the handler?*
A `ctx context.Context` and a typed input, whose fields are read directly, as in `input.Query`.

**Go, card 3.** *How is the opening user turn written?*

```go
Messages: []anthropic.BetaMessageParam{
	anthropic.NewBetaUserMessage(anthropic.NewBetaTextBlock(
		"Search for information about the climate of San Francisco",
	)),
},
```

This field belongs to `anthropic.BetaMessageNewParams`.

**Go, card 4.** *What creates the runner, and what yields the last message?*
`client.Beta.Messages.NewToolRunner` takes a `[]anthropic.BetaTool` and an `anthropic.BetaToolRunnerParams`. Calling `runner.RunToCompletion(ctx)` returns the final message and an error.

**Java, card 5.** *Which annotations describe the input class?*
`@JsonClassDescription` goes on a class such as `SearchDocuments`, and `@JsonPropertyDescription` goes on a field such as `query`.

**Java, card 6.** *How does that class become a runnable tool?*
Through `BetaRunnableTool.of(SearchDocuments.class, input -> {...})`, whose lambda returns `BetaToolResultBlockParam.Content`.

**Java, card 7.** *Where does the client come from, and how is the runner built?*

```java
AnthropicClient client = AnthropicOkHttpClient.fromEnv();

BetaToolRunner runner = client.beta()
    .messages()
    .toolRunner(MessageCreateParams.builder()
        .model(Model.CLAUDE_OPUS_5_6)
        .maxTokens(1024)
        .addUserMessage("Search for information about the climate of San Francisco")
        .addTool(searchDocuments)
        .build());
```

**Both, card 8.** *Where is the tool registered?*
Go passes it in a slice that is a separate argument from the request parameters. Java adds it to the parameters builder with `addTool`.